A payroll-export tool keeps its own list of jobs that the agent has requested, and finished ones never leave the list, because the code looks for the same ID field on every reply.

Claude Managed Agents (beta) has three call events and three result events, and each result names its call through a different field. The TypeScript reference custom tool loop (SDK 1.19.0 or later) tracks them like this:

```typescript
switch (event.type) {
  case "agent.custom_tool_use":
  case "agent.tool_use":
  case "agent.mcp_tool_use":
    calls.set(event.id, event);
    break;
  case "user.custom_tool_result":
    states.set(event.custom_tool_use_id, "closed");
    break;
  case "agent.tool_result":
    states.set(event.tool_use_id, "closed");
    break;
  case "agent.mcp_tool_result":
    states.set(event.mcp_tool_use_id, "closed");
    break;
}
```

`calls` and `states` are maps keyed by the call event's ID. Custom tool results match on `custom_tool_use_id`, results of the agent's own tools on `tool_use_id`, and MCP results on `mcp_tool_use_id`.